The daily-brief skill, included in the Greenhouse plugin for Claude, builds a recruiter's morning brief from Greenhouse applications and scorecards and shows it as a page. The brief covers decisions that are waiting and scorecards that were started but not submitted. It also lists quiet candidates and new candidates, and it gives a status word for each req (job requisition).